The ZDR exception in Claude Managed Agents has two parts that must hold at once. ZDR means zero data retention, and Managed Agents (beta on the Claude API and Claude Platform on AWS) is otherwise not eligible for it. The first part is that Managed Agents is self-hosted, and the second is that it is under Legacy ZDR. A self-hosted setup that lacks Legacy ZDR is not listed as eligible.